**I figured that streaming tool arguments without server-side buffering would fall outside zero data retention. True?**

No. Requests that use fine-grained tool streaming are eligible for zero data retention (ZDR). The feature sends a tool's input to your client as Claude generates it, without buffering or JSON validation, and you enable it in the Claude API by setting `eager_input_streaming` to `true` on a user-defined tool in a streaming request.

The eligibility comes with one caveat: restrictions apply to Covered Models. Before relying on ZDR for these requests, check whether the model you call is a Covered Model and which restrictions apply to it.